**Amazon Q in Connect in Three Stages: Origins, Need and Outlook**

Anthropic's Claude Platform case study on Amazon Q in Connect, the Claude-powered customer service assistant of Amazon Connect, profiles it under the software industry, with a large company size, a North America location and AWS as partner. The account can be read in three stages.

**From day one.** Jack Hutton, Principal Product Manager for Amazon Q in Connect, said that Amazon Connect has always offered self-service solutions. By his account, the aim from the start was to integrate AI so that both agents and customers had a better experience. He named three ways of getting there: faster resolutions, avoiding unnecessary escalations, and resolving issues on the first contact.

**The need for more sophisticated AI.** The case study credits traditional AI with working well for certain scenarios. It adds that more complex interactions, those involving language nuances and ambiguous questions, can benefit from more sophisticated AI capabilities, which let organizations better support agents and customers when needed. What the team required was a solution with two roles, assisting agents and directly serving customers.

**What Hutton expects next.** Hutton predicted that businesses will use generative AI, including Q, for self-service use cases that are ambiguous and highly fluid. In his view, this lets human agents concentrate on complex issues that require expertise, which enhances both customer satisfaction and employee development.